**Keeping other organizations' Claude agents out of your token endpoint**

Every organization's Claude Tag identity tokens come from the same issuer, so the issuer alone doesn't show that a token is yours. An authorization server therefore has to look further and refuse tokens whose `sub` lacks the organization's **Subject prefix** at its start. Pinning `iss` and refusing any `tenant` value other than your organization ID achieves the same result. The console won't catch a mistake here, because its connection check probes gateways and skips token endpoints. This mandatory minimum filter is called the subject check.